**Q: A teammate says agentic coding always needs `xhigh`. Does that apply to Claude Sonnet 5.5?**

No. Starting at `xhigh` for coding is the advice for Claude Opus 4.7 and Claude Opus 4.8. Claude Sonnet 5.5 has its own starting points for effort, the `output_config.effort` setting that trades thoroughness against token use:

- **Agentic coding and multistep tool use:** begin at `medium` for well-specified tasks, and move to `high` for harder or longer ones.
- **Chat and other latency-sensitive work:** begin at `medium` or `low`.
- **Workloads that are neither agentic nor latency-sensitive:** begin at `high`.

On Claude Sonnet 5.5, `xhigh` and `max` belong only where your evals show a quality gain. If your teammate wants `xhigh`, test it against `medium` and `high` first.